A paralegal at a small firm spends much of her week asking Claude questions about long PDF agreements. The answers are useful, but before she passes one to an attorney she wants to see where in the document it came from. She wonders whether something can be attached to Claude for that purpose.

CiteLLM addresses this need. It is a connector listed in the Claude marketplace on claude.com, and its own tagline calls it "the verification layer for answers from your PDFs." According to CiteLLM, each answer about a PDF arrives with a citation to the page and passage behind it.

To start, she opens the CiteLLM listing at https://claude.com/marketplace/plugins/citellm-connector and chooses "Add to Claude," which opens in a new tab. She signs in to CiteLLM with Google.